# Configuration review: Claude Tag access plan for a partner project

An admin submitted this plan for Claude Tag (Claude in Slack channels). A bundle is a group of access applied together, and Slack Connect is how a channel is shared with another company.

> 1. Create a second issue-tracker credential with **Add credential**; it will work in private `#proj-core` right away.
> 2. Share `#proj-partner` through Slack Connect. Its old bundle won't matter, since it was attached before sharing.
> 3. In `#proj-partner`, rely on the workspace's monitoring credential, or on a member's personal connector.
> 4. Apply a bundle to a name pattern for the project channels that exist today.

**Item 1 is missing a step.** For a connector already on the **Claude's connectors** tab, **Add credential** in the **⋮** menu at the top of its page produces a credential that is off everywhere. Pick it in the `#proj-core` row under **Assign access**, and use **Add place** if the channel isn't listed.

**Item 2 is wrong.** After Claude is turned on in the shared channel, it has the connector credentials of bundles attached directly to it, including those attached before sharing, plus those of bundles attached specifically for Slack Connect channels. It can use them for anyone it answers, partner staff included. Before sharing, check the **Claude's access** table and remove the channel from any bundle not meant for the other company.

**Item 3 won't work.** Credentials inherited from the workspace or the **Slack** page don't reach a channel shared with another company, and personal connectors don't either.

**Item 4 is wider than described.** This is a channel rule, which an Owner applies. It reaches every matching channel in one workspace or in all of Slack, and channels created or renamed later count as well.